Editors at a local newsroom type notes such as "check the second quote" into a side panel, and the backend forwards each note to a fact-gathering agent in a Managed Agents session. The developer currently logs a line by hand before and after every forward.

OpenTelemetry tracing in the Anthropic SDK can replace those log lines. The SDK traces the requests that the application's code sends, and events sent to a session are such requests. Each one becomes a span, a traced operation, which the backend's exporter sends to the observability platform. She registers a tracer provider before the first call.

The session itself and the agent's work inside it are covered by API tracing, which she sets up as well. SDK tracing of Managed Agents is listed for the Claude API, Claude Platform on AWS, and Claude Models on Google Cloud (Anthropic managed).